**Read-only mode is on, yet a coworker changed something in Claude Tag by hand. Bug?**

*I believed nothing could be edited manually anymore, so this surprised me.*

It may well be expected behavior. Claude Tag read-only mode stops most manual Claude Tag changes in claude.ai and Slack, but it has exceptions. Its purpose is to help keep Claude behaving as your pipeline configured it, where the pipeline is the scripts or Terraform configuration that call the Claude Tag API. One allowed change is editing what a Claude Tag Bundle holds; Bundles give Claude access to things such as repositories. Check your coworker's edit against the Claude Tag read-only mode rules, which list the exceptions. The Claude Tag API is in beta and limited to Claude Enterprise organizations.